# Worked example: four interruptions during a refactor in VS Code

Priya is refactoring a billing module with Claude Code in VS Code, and four messages interrupt her afternoon.

**A new session without the plan.** She moves to a new session and sees `Plan not copied: The new session starts without a plan file.` She still needs that plan, so she asks Claude to produce it again in the new session:

```text
Write the plan for splitting the billing module again before you change any files.
```

Had she no longer needed the plan, she could have carried on without it.

**A diff that won't open.** While she reviews the edits, VS Code shows `Diffs didn't load`. She clicks one of the diffs to retry. Reloading the window is the other option, and the same two remedies apply to `Couldn't load the diff view or code colors`.

**A blocked rewind.** One edit is wrong, so she tries to rewind the code to its earlier state. Claude Code answers `A message is still queued`. She stops Claude first and then does what the remainder of the message tells her. `A /clear is still queued` would be handled in the same order.

**An unexpected sign-in screen.** Later the sign-in screen displays `The last request was refused`. Priya selects **Cancel**, reads the error that appears in the conversation, and looks up that text in the Claude Code error reference to find its fix.